**Q: Where does `prompts/03-stress-test.md` fit in Anthropic's Claude Code Migration Kit?**

The file carries the number 03, but it belongs to Step 2 of a migration. In the Claude Code Migration Kit (GitHub repository anthropics/code-migration-kit-with-claude-code), `prompts/03-stress-test.md` is the prompt titled "Stress-test the rules". Its job is to try the migration's rulebook, the set of translation rules, on real code before large-scale translation begins. You use it once three planning artifacts have been signed off: the rulebook, the inventory and the dependency map. It also has a prerequisite on the repository side, which is that RULEBOOK.md and the inventory must already be committed.